"We realized we couldn't just build a better API–we needed to help establish the patterns and principles that would let the ecosystem mature," Dexter Horthy told Anthropic. The realization followed conversations through Q1 2025 with dozens of engineering teams building AI agents, each of which, by his account, had rolled its own agent architecture. Those conversations were the customer discovery work of HumanLayer, the YC F24 startup.